**What exactly stays on my side when I pick a self-hosted sandbox over the cloud option for Claude Managed Agents? I'd like the precise difference.**

The sandbox's files and processes. With a self-hosted sandbox they remain on your worker, the program that you run to execute the agent's bash and file tool calls. With a cloud environment, where Anthropic runs the sandbox, the sandbox's files and state reach Anthropic. Four things reach Anthropic under both options: the conversation history, tool results, skills, and memory stores. So a file that sits on your worker stays there, but content from it that a tool returns to the model travels as a tool result. Claude Managed Agents is in beta.